**Checking a list of exports before building the buttons**

Tomasz works on internal IT tooling and is planning which files his team's helper panel in Claude should let colleagues save. His draft list has a `.bat` file, a `.lnk` shortcut, a `.dmg`, a `.jar`, and a CSV inventory.

The panel is an MCP App, an MCP server's interactive UI rendered in Claude. It saves files through `app.downloadFile`, which requires `@modelcontextprotocol/ext-apps` 1.1.2 or later. Claude refuses a file sent this way when its name ends in a blocked extension. The blocked extensions include:

* `.exe`
* `.bat`
* `.js`
* `.jar`
* `.dmg`
* `.lnk`

These six are examples from a list that covers programs, installers, shortcuts, and some script types. Four of Tomasz's five files match them, so Claude would refuse those. The CSV inventory is the one export from his draft that he can build a button for.